**Q: Say AI saves me a few hours a week at my landscaping company. Does the Claude Academy course say anything about what that saved time is for?**

It names two outcomes. One of the key takeaways in the first lesson of "AI Fluency for small businesses" is that every efficiency gain should translate into better customer service and more time for high-value work. For your landscaping company, that means the hours AI frees up should show up in how well you serve customers and in the time you can spend on your most valuable work. The course applies this expectation to every efficiency gain from AI, whichever part of your operations it comes from.